**Letting Claude Code move on when you don't answer a question**

By default, a multiple-choice question that Claude asks through Claude Code's `AskUserQuestion` tool waits indefinitely for a reply. If you want Claude to carry on after you leave one unanswered, open `/config` and use the **Question auto-continue timeout** row to pick `60s`, `5m`, or `10m`. The same value can be written to your user `settings.json`, where the setting is called `askUserQuestionTimeout`.

Three situations ignore the timer: background sessions, screen reader mode, and sessions connected to Remote Control. Nothing other than `AskUserQuestion`'s multiple-choice questions is subject to this timeout.